# Design note: device responsibilities for the Claude Science desktop app

**Status.** Access to the standalone Claude Science desktop app ended on December 16, 2026 (January 8, 2027 for Enterprise), and Claude Science is now in Claude. This note records how the app divides duties on the computers that ran it.

**Division of labor.** Anthropic provides the Claude models that the app calls. The app itself is client-side software, installed and run by the organization on computers under its control. Several data matters are therefore settled on the device.

**Disk protection.** The app keeps its data in a local folder. Two things are encrypted there: sign-in tokens, and the credentials members save for compute and cloud storage. Operating-system permissions are what guard the remainder. The organization's full-disk encryption and device management policies should cover this folder.

**Telemetry.** The app sends Anthropic usage telemetry and error reports. Their contents are app, device, and timing data, with account and organization identifiers attached to telemetry events. They carry no file names, no file contents, and no conversation content. Turning them off is done with a device setting, which also turns off feedback; no organization setting exists for telemetry.

**App version and dictation.** Dictation audio is streamed to Anthropic's speech-to-text service, and only during the time a member dictates. The installed version decides what happens when the app can't use that service:

- From version 0.1.75, dictation does not start.
- Before version 0.1.75, in a browser such as Chrome or Edge, the app switched to the browser's own speech recognition, which meant the browser's vendor processed the audio.

Dictation, like telemetry, has no organization setting.